To get a skill that guides managers from collecting input to a finished draft while sticking to the company's own rating language, an HR administrator gives Claude Cowork access to a folder with the framework, rating definitions and template, then sends a three-sentence request. The request produces /manager-review, and its recommended wording is:

```
Help me build a /manager-review skill for our managers. The skill should walk a manager through gathering input, scoring against our competencies, and drafting the review in our template. It should quote our rating definitions verbatim and never invent criteria that aren't in the framework.
```